Stuck on a failed CloudFormation deploy, an engineer for a bookstore's recommendation chatbot reaches for the usual trick: rerun with verbose logging and paste everything into an email.

Skip that flag. While setting up Amazon S3 customer-owned storage for Enterprise Frontier Safeguards (EFS, in beta) on Claude Platform, don't add `--debug` to any command, since debug output can include your AWS session token.

Two routes lead to the failure reason. You can run the two read-only commands displayed below the deploy command in the **Create in AWS** step of the Claude Console's **Connect storage** dialog. Alternatively, open the stack in the AWS CloudFormation console and read its **Events** tab. If the cause remains unclear, send all of the output to your Anthropic account team. An instant `Fn::Select` error has its own known cause: a stack name and `RoleDigest` that don't match.